**`mcp-inspector` fails at launch with a short error. How do I get a stack trace, and will the `DEBUG=0` in my shell interfere?**

Set `MCP_DEBUG` or `DEBUG` to a meaningful value. These are the two environment variables that the MCP Inspector launcher reads itself, and either one appends the error stack to a top-level `--web` or `--tui` failure. The TUI also reads both, under the same rule, for its own top-level failure.

```bash
MCP_DEBUG=1 mcp-inspector --tui
```

The values `0`, `false` and empty read as off, so your stray `DEBUG=0` doesn't turn stack traces on. `DEBUG` also still works as the npm `debug` package's namespace filter. The exception is `--cli`, where a failure always prints its JSON error envelope instead of the stack.